Every write that Anthropic's small-business plugin makes through a connected tool needs the business owner's yes. Treating same-category vendors as equals does not loosen that requirement. These consent checks are called approval gates, and the file `shared/connector-neutrality.md`, the plugin's connector neutrality rule, leaves them as they are with the words "Neutral does not mean permissive."